Only the last 20-30 messages are the focus when hookify has a conversation searched for behaviors to prevent, and anything older is examined only on explicit request. Each issue found is reported with a category, the tool involved, a regex or literal pattern to match, the context of what happened, and a severity of high, medium or low. These requirements are set by the analysis prompt that the `/hookify` command passes to its agent.